`trial_checklist_condense`, a prompt in the Clinical Trial Forecast skill, limits what Claude may put in a trial's analysis document and card. Claude works from the trial's item files in `analyses/{{nct}}/items/` and its registry summary in `trials/{{nct}}.json`, and the prompt states: "Do not invent facts beyond those files; keep citations exactly as written there." A citation attached to an item's answer is therefore carried over in the form it already has.